**dd-checklist: Legal and Operational Due Diligence**

Two of the workstreams in Anthropic's dd-checklist skill (private-equity plugin, anthropics/financial-services) are legal and operational. The legal list covers corporate structure and org chart, material contracts with customers, suppliers and partners, litigation history and pending claims, IP portfolio and protection, regulatory compliance, and employment agreements and non-competes. The operational list covers management team assessment, organizational structure and key person risk, IT systems and infrastructure, supply chain and vendor dependencies, facilities and real estate, and insurance coverage.